**Q: I saved an edit to my Claude Code mod while a hook was still running, and now my agent is missing. The log has this:**

```
first-mod: $.agent.register refused: the hooks module that made the call is no longer loaded (it was reloaded or removed)
```

**What happened?**

The agent wasn't registered, because your mod was reloaded or unloaded before the call was made. A reload loads a fresh copy of the hooks module, and this `$.agent.register` call came from code still running in the old copy, such as a hook that hadn't returned yet. If that hook doesn't catch the rejection, it fails and Claude Code skips it. Making the call in your `session.start` hook avoids the problem, since that hook runs again in each fresh copy after a reload.